`/token`, `/register` and the discovery endpoints must be reachable by Anthropic's back end, or OAuth fails for an MCP server connected over a Claude Platform MCP tunnel (research preview). An authorization server that filters callers by source IP can block that access. If adding Anthropic's egress ranges to the allowlist is unappealing, split the endpoints: the user's browser keeps requesting `/authorize` on the allowlisted public hostname, and the back-end calls go through the MCP tunnel.